Claude Docs is one of the named kinds of artifacts that Claude offers for common work. It is best for a document that a person, their teammates and Claude all write in at the same time. A person can ask for Claude Docs by name in a request, or describe the writing job and let Claude pick the kind of artifact that fits the task.